**Which command? A guide to slash commands in Claude Code 2.1.110 and 2.1.111**

Claude Code is Anthropic's agentic coding tool, and its slash commands are typed at the prompt. This guide matches a goal to a command that was new or changed in these two releases.

**If you want a thorough review of your code,** use `/ultrareview` (2.1.111). It performs a comprehensive review in the cloud through parallel multi-agent analysis and critique. Give it no arguments for the current branch, or write `/ultrareview <PR#>` to have it fetch and review a particular GitHub PR.

**If you want an allowlist for routine tool calls,** run the `/less-permission-prompts` skill (2.1.111). It looks through transcripts for common read-only Bash and MCP tool calls and suggests a prioritized allowlist for `.claude/settings.json`.

**If the display flickers,** run `/tui fullscreen` (2.1.110), which moves to flicker-free rendering in the same conversation. A `tui` setting came with the command, and `autoScrollEnabled` lets you disable conversation auto-scroll in fullscreen mode.

**If you are looking for focus view,** use `/focus` (2.1.110). `Ctrl+O` no longer reaches it, since that key now switches only between the normal and verbose transcript.

**If the colors should follow your terminal,** open `/theme` and select "Auto (match terminal)" (2.1.111), which matches dark or light mode.

**If you want skills ordered by size,** open `/skills` and press `t` to toggle sorting by estimated token count (2.1.111).